Ninety-four columns is the width at which the code map and the information panels are placed side by side during a Claude Security scan, and any wider window gets the same arrangement. A much smaller terminal still qualifies, as long as it offers no fewer than 30 columns and 8 rows. Both thresholds belong to the full-screen view that the `claude-security` command opens when it is given the `--tui` flag.